**Safe to delete my old .claude files after migrating?**

*The plugin tests fine with `--plugin-dir`, so I was about to wipe the originals in `.claude/`. We also run `claude -p` in CI, if that matters.*

Not yet. In Claude Code, `--plugin-dir` loads a plugin for one session only, so wait until the plugin loads without that flag. At that point you can delete the skill, agent and command files you copied, plus the `hooks` object in your settings file.

Two exceptions apply. Keep agent files in `.claude/agents/` that set `permissionMode`, `hooks`, `mcpServers` or `initialPrompt`, since plugin agents ignore those fields. And skip the cleanup altogether if you also work somewhere a repository plugin doesn't load.

Your CI may be such a place: a `claude -p` run in a checkout that was never trusted is one example.